Priya runs a support bot on Haiku 5.5 with `thinking: {"type": "disabled"}` because replies have to arrive quickly. When a tangled billing question comes in, she wants the model to work harder on that one turn without losing her prompt cache.

The Claude API's tool for this is the per-message effort change, a beta enabled with `mid-conversation-output-config-2026-07-01`. Effort sets how thorough the model is, and appending this message changes it mid-conversation:

```json
{"role": "system", "content": [], "output_config": {"effort": "high"}}
```

Her current setup can't use it, though. The per-message form works on all Claude 5.5 models with adaptive thinking, where the model decides for itself how much to think. It does not work with Haiku 5.5's thinking turned off, or with Sonnet 5.5's `thinking: {"type": "between_tools"}` setting. To change effort by message, Priya needs to run the conversation with adaptive thinking.